A receiver that inspects a tool call's token from a self-hosted Claude Managed Agents server may find who created the session and where they signed in. The creator's subject appears as `actor_sub`, and the `issuer_url` of their `auth.issuers` entry appears as `actor_iss`. Reading either claim as that caller's approval of the call would be a mistake, since neither means that. Whether the server adds the pair is governed by `agent_identity.actor.enabled` (`CMA_AGENT_IDENTITY__ACTOR__ENABLED`), which is `true` unless you change it.